**Pointing the next session at one failing test**

A coworking-space membership system is three sessions into a Claude build. Its developer wants the fourth session to see overall status quickly and know which failure comes next. Anthropic's state-tracking example uses two linked files. `tests.json` has a `tests` array of entries with `id`, `name` and `status`, plus top-level counts `total`, `passing`, `failing` and `not_started`:

```json
{
  "tests": [
    { "id": 1, "name": "authentication_flow", "status": "passing" },
    { "id": 2, "name": "user_management", "status": "failing" },
    { "id": 3, "name": "api_endpoints", "status": "not_started" }
  ],
  "total": 200,
  "passing": 150,
  "failing": 25,
  "not_started": 25
}
```

The freeform `progress.txt` records the session's fixes, names the next step by test number, and warns against removing tests:

```text
// Progress notes (progress.txt)
Session 3 progress:
- Fixed authentication token validation
- Updated user model to handle edge cases
- Next: investigate user_management test failures (test #2)
- Note: Do not remove tests as this could lead to missing functionality
```

The "#2" matches the failing entry's `id`.